**Q: I've wired several MCP servers into Claude Code, and a few of them can delete things. Can one hook guard all of those tools, or do I have to list each by name?**

One hook with a pattern as its matcher is the approach taken by MCP Tool Monitoring in "Common Hook Patterns", a reference in Anthropic's plugin-dev plugin. To protect against destructive MCP (Model Context Protocol) operations, it places a prompt-based hook on the `PreToolUse` event with the matcher `"mcp__.*__delete.*"`. The prompt raises three questions: whether the deletion is intentional, whether it can be undone and whether there are backups. It says to return 'approve' only if the operation is safe.

```json
{
  "PreToolUse": [
    {
      "matcher": "mcp__.*__delete.*",
      "hooks": [
        {
          "type": "prompt",
          "prompt": "Deletion operation detected. Verify: Is this deletion intentional? Can it be undone? Are there backups? Return 'approve' only if safe."
        }
      ]
    }
  ]
}
```